On a train with no signal, a developer opens her eval dashboard for a hiking-route recommender and finds a blank space where the chart belongs. The page pulls its charting library from a CDN and its typeface from a font host.

A custom page for a Claude hillclimb or eval, meaning one built in addition to `report.html`, loads nothing from the network. That rules out CDN scripts, fonts and images. The page is one self-contained static `.html` file, so its script and styles are written into the file and its images are inlined as `data:` URIs. A `Content-Security-Policy` meta tag stops embedded content from loading anything remote as well. Built this way, the dashboard opens straight from `file://`, with or without a connection, and the eval data stays on the machine.